`client.messages.batches.cancel` cancels a Message Batch in the Claude API Ruby SDK. Its argument is the batch's ID, the `id` on the object returned by `client.messages.batches.create`. The method sits on the same `client.messages.batches` resource as `create`, `retrieve` and `results_streaming`, which handle submitting, checking and reading a batch.

```ruby
client.messages.batches.cancel(batch.id)
```